Live streaming in a Zoom Windows Meeting SDK app runs through `GetMeetingLiveStreamController()`, which returns an `IMeetingLiveStreamController`. Whiteboard work uses `GetMeetingWhiteboardController()` and `IMeetingWhiteboardController`. Polls and surveys come from `GetMeetingPollingController()` as `IMeetingPollingController`, and Q&A from `GetMeetingQAController()` as `IMeetingQAController`. Webinar features need `GetMeetingWebinarController()` for `IMeetingWebinarController`, while breakout rooms need `GetMeetingBOController()` for `IMeetingBOController`. Each getter is called on the meeting service, as the Zoom plugin in Anthropic's knowledge-work-plugins repository documents.